A user may describe an ERP document loosely, for example as "the bill for Acme last week", "Bill 9988" or "INV-123". The TRES queries `erpInvoices` and `erpBills` have a `freeText` filter that handles wording of this kind. Such references are therefore acceptable input for tres-invoice-bill-matching, the skill in the TRES Finance plugin for Claude Code that matches invoices and bills to ledger transactions.